**Q: Apply, View, Finish setup: the Verification Portal's labels for Enterprise Frontier Safeguards confuse me. What does each one want from me?**

Each label marks a different stage of getting Enterprise Frontier Safeguards (EFS, in beta) for Claude Models on Google Cloud (Anthropic managed):

- **Apply** on the card means that your company still has to submit an application.
- **View** means that your company has already applied, so open the application's page.
- **Finish setup** on that page takes you to the terms. If it isn't shown, wait for the decision.

When the portal won't open, or none of these cases explains why you lack access, go to your Anthropic account team or contact support.